**Pipeline Architect and Debugger: The Two Agents in the Pixeltable Plugin Compared**

The Pixeltable plugin, which supports building multimodal AI applications on Pixeltable's tables, comes with two specialist agents. One is called the Pipeline Architect and the other the Debugger. The plugin's listing says that both encode Pixeltable-specific best practices and anti-patterns, with the aim of keeping users away from common pitfalls. They differ in the job that each one does.

| | Pipeline Architect | Debugger |
|---|---|---|
| Job | Designs Pixeltable schemas for multimodal ML pipelines | Diagnoses Pixeltable pipelines that are failing or stale |
| Approach | Maps out tables, views, computed columns, indexes, and user-defined functions (UDFs) | Uses CLI inspection and SDK validation |

The Pipeline Architect is concerned with structure. A schema here is the plan of a pipeline's parts, and the agent lays out which tables, views, computed columns, indexes, and UDFs belong in it. The Debugger deals with a pipeline that already exists, and its scope takes in stale pipelines as well as ones that fail. Its two methods are inspection through the command-line interface (CLI) and validation through the software development kit (SDK).

Users get guidance from these built-in agents by asking in plain language. The listing offers three sample requests: "design a RAG pipeline for PDF documents", "debug why my computed column returns empty results", and "set up a video search table with embedding indexes". The first is worded as a design task and the second as a diagnosis, which mirrors the split between the two agents.